**`$OUTPUT_DIR` in `k12-check-for-understanding`**

`$OUTPUT_DIR` is the directory where Anthropic's `k12-check-for-understanding` skill (anthropics/k12-teacher-skills) has Claude write its student and teacher HTML files. Claude first creates it:

```bash
mkdir -p "$OUTPUT_DIR"
```

It then writes a file such as `"$OUTPUT_DIR"/cfu_equivalent-fractions_student.html` and the matching `_teacher.html`, lists the directory, and confirms that both are present and non-trivial. The runtime delivers from that location, so a file written only to `/tmp` never reaches the teacher. When no `$OUTPUT_DIR` exists, Claude presents both documents inline in its reply, clearly separated.